# Operating `anthropic_beta_skill`: questions and answers

These answers concern the `anthropic_beta_skill` resource in the Anthropic Terraform provider, which manages a Claude skill, a directory of files with `SKILL.md` at its root.

**Why does Terraform refuse to destroy the skill?**
The boolean `deletion_protection` is `true` unless set otherwise, and while it is `true` Terraform will neither destroy nor replace the skill. Add the following line to the resource and apply it as its own change first, then carry out the destroy or replacement:

```terraform
deletion_protection = false
```

**What is lost when the skill is destroyed or replaced?**
Every published version of the skill is deleted in either case.

**Someone published a version without Terraform. What happens next?**
The next apply publishes the files from the Terraform configuration once more.

**The API no longer accepts a value in `betas`. How is that fixed?**
Correct the list, then run:

```shell
terraform apply -refresh=false
```

The resource's optional `betas` argument is a list of strings sent in the `anthropic-beta` header, in addition to whatever the provider's `betas` setting sends. An edit that touches only this list is an in-place update.

**Can Terraform take over a skill that already exists?**
Yes, import is supported. Pass the resource address and the skill's ID to `terraform import`, as in this example for a resource labelled `example_beta_skill`:

```shell
terraform import anthropic_beta_skill.example_beta_skill '<skill_id>'
```